Diego is a test engineer who needs a realistic mock reply so that his suite can check the "send the customer a verification link" flow without touching the network. He wants the true field names, not guesses.

The flow uses Create Action URL, an endpoint of the Claude API's beta user profiles API (`POST /v1/user_profiles/{user_profile_id}/action_urls`). A successful response has status 200 and looks like this:

```json
{
  "expires_at": "2026-03-15T10:15:00Z",
  "type": "user_profile_action_url",
  "url": "https://platform.claude.com/user-profiles/enrollment/M3J0bGJxZ2ppMnptbnB1"
}
```

The `expires_at` field is a timestamp, `type` is set to `"user_profile_action_url"`, and `url` is the link to give to the person who takes the action. Diego's tests can assert on the `type` value, parse `expires_at`, and confirm that the application forwards `url` to the end customer whom the user profile represents.